A two-person consultancy has a practical worry. Hana writes code and spends her day in Claude Code, while her partner Olu, who handles clients, uses Claude Chat and Cowork. They want to share one way of setting up automations, and neither wants to keep jumping between applications to do it.

The Make plugin's marketplace listing addresses both of them. It says users can build, run and manage Make automations and AI Agents from Claude Chat, Cowork or Claude Code. The listing adds that these automations are connected to the apps and data they need, and that the work happens without switching tools. On that description, Hana can work on a Make automation from Claude Code and Olu can manage one from Claude Chat or Cowork, each staying where they already work.